# Capacity note: long conversations on Claude Opus 4.6 after March 13, 2026

Consider an assistant built on the Claude Messages API whose users keep adding screenshots and PDF pages to one long conversation. Three changes released on March 13, 2026, and one from February 19, 2026, altered how such a service is sized.

**Context length.** The context window is the amount of material, measured in tokens, that a request can hold. On March 13 the 1M token window came out of beta for Claude Opus 4.6 and Claude Sonnet 4.6. A conversation that crossed 200k tokens on either model worked automatically, required no beta header and was charged at standard pricing. Claude Sonnet 4.5 and Claude Sonnet 4 were not included, because their 1M window remained in beta at that date.

**Rate limits.** The dedicated rate limits for 1M context were removed for all supported models. From that day an account's standard limits applied across every context length, so a capacity spreadsheet no longer needed a separate row for long-context traffic.

**Attachments.** A request using the 1M token context window could carry 600 images or PDF pages, up from 100. The ceiling is counted per request, and the higher number was tied to use of the 1M window.

**Caching as history grows.** Automatic caching had launched for the Messages API on February 19, on the Claude API and Microsoft Foundry. With a single `cache_control` field in the request body, the system cached the last cacheable block and advanced the cache point as the conversation lengthened. Nobody had to manage cache breakpoints by hand, and teams that wanted fine-grained optimization could keep using block-level cache control alongside it.